**Q: Anthropic announced self-hosted sandboxes and MCP tunnels at the same time. Why pair them? What do they add up to?**

They cover two different parts of what a Claude Managed Agent does. Self-hosted sandboxes (announced in public beta) concern the place where the agent executes its tools, which becomes an environment the customer configures. MCP tunnels (announced in research preview) concern the services the agent reaches, namely private Model Context Protocol servers inside the customer's network. According to Anthropic, which announced both at Code w/ Claude London 2026, the combined result is that the tool-execution environment and the services the agent reaches both run within an enterprise's established boundaries. The agent loop itself stays on Anthropic's infrastructure.